Building an internal admin page for a publishing house, Joaquín sketches a screen showing the access levels defined in the company's Claude organization, with buttons to add, edit and remove them. Before wiring the buttons, he checks what the Anthropic Python SDK supports.

Those access levels are RBAC (role-based access control) roles, and the SDK exposes them through beta read methods only. `client.beta.organization.rbac_roles.list(**params)` calls GET /v1/organizations/rbac_roles and returns `SyncPageCursor[BetaRBACRole]`. `rbac_roles.retrieve(rbac_role_id)` calls GET /v1/organizations/rbac_roles/{rbac_role_id} and returns a single `BetaRBACRole`. The Python SDK offers no create, update or delete method for roles, so Joaquín's screen can display them, but his three buttons have no SDK method behind them. In the code, `client` is the SDK client and `params` holds keyword parameters.

```python
roles = client.beta.organization.rbac_roles.list(**params)
role = client.beta.organization.rbac_roles.retrieve(rbac_role_id)
```